**The timeout entry in `errors.jsonl`**

A timeout entry in `errors.jsonl` is what a Claude API eval harness writes when the per-case wall-clock ceiling, the hard limit on a case's total time, cuts an attempt off. `errors.jsonl` is the sidecar for attempts that never produced a scorable output, each stored with a failure class. The timed-out attempt must never be scored as a zero.